# Rollout checklist: Claude Desktop v19.9903.0 and v19.9903.1

Several changes in these two releases of 2026-12-10 depended on order. Items marked 3P concerned third-party deployments.

**Before computers updated**

- [ ] *SSH hosts (v19.9903.1).* Add Claude Code 2.1.345 wherever the organization installs it on hosts itself, serves it from its own mirror, or starts its own copy through a launcher. Without it, computers might not reach SSH sessions there.
- [ ] *macOS profiles (v19.9903.0).* Remove `cleanupPeriodDays` from `Settings` in any `com.anthropic.claudecode` profile. Claude Code on macOS began applying those settings, and this one permanently deletes older Code conversations.
- [ ] *Automatic marketplaces (3P, v19.9903.0).* Set `installationPreference` to `available` for any entry to be kept off. Automatic `allowedPluginMarketplaces` entries on the organization's own server, and for four of Anthropic's marketplaces, began installing with no commit SHA and tracking the newest version.
- [ ] *Plugin paths (3P, v19.9903.0).* In marketplaces that set `metadata.pluginRoot`, correct the `source` of each plugin stored there so that it starts with `./` and gives the full path from the marketplace's root. Only such plugins loaded.

**With older versions in mind**

- [ ] *Tool list (3P, v19.9903.0).* `WebSearch` and `WebFetch` entries in `disabledBuiltinTools` could now cover only Code or everything except Code. Keep at least one plain entry, since older versions otherwise turn off every built-in tool.

**After every computer had v19.9903.0**

- [ ] *Microsoft 365 (3P).* Only then add new permissions to the built-in connector's `scope` for OneNote, sharing links, and contact details in people search.